# Version checklist for four Claude Code environment variables

Whether these variables do anything depends on the installed Claude Code version.

**v2.1.214 and later: `CLAUDE_PID`.** Claude Code exports its process ID to hook commands and to Bash and PowerShell tool commands. Scripts that must identify or signal the parent Claude Code process on purpose read it from there. It also supports a Linux safeguard: the Bash tool's shell integration rejects a `pkill` pattern that would match Claude Code's own process.

**v2.1.260: `CLAUDE_SUBAGENT_BG_SHELL_MAX_MS` removed.** The variable used to cap the run time of a background shell command launched by a subagent. It was measured in milliseconds and defaulted to 60 minutes. Setting it now has no effect.

**v2.1.296 and later: PowerShell support for `CLAUDE_ENV_FILE`.** The variable names a shell script whose contents run before every Bash command in the same shell process. Exports in the script reach the command, which is how virtualenv or conda activation persists from one command to the next. From this version on, PowerShell commands also get the script's variables, subject to certain conditions.

**v2.1.348 and later: `CLAUDE_GATEWAY_KEY_EXCHANGES`.** This one is set on a Claude apps gateway host. It holds the TLS key exchanges offered on the gateway's outbound connections, colon-separated and in order of preference, for example `X25519MLKEM768:P-384:P-256:X25519`. Check the spelling, because an unknown name keeps the gateway from starting. Check the servers too, because one that accepts nothing on the list refuses the connection. For Postgres, the list is used only when `sslmode` is `verify-ca` or `verify-full`.